**I snapshot every request setting at turn one and reuse it forever, to protect thinking signatures. Overkill?**

For most settings, yes. When you replay `thinking` blocks to the Claude API, the preserved-thinking prefix check verifies that the earlier conversation is unchanged. As of today, these parameters are outside that comparison:

- `model`
- `max_tokens`
- `temperature` and other sampling parameters
- `tool_choice`
- `metadata`
- `stop_sequences`
- `stream`
- `service_tier`
- `output_config`, effort included
- the `thinking` configuration itself

Altering any of them between requests is not an edit. Treat `model` with more care, because changing it triggers a separate model check, reported as `model_binding_mismatch`, which asks whether the new model reads blocks from the one that produced them. Tool definitions are compared, so keep those stable.